Late on a Friday, a site reliability engineer is asked who belongs to the company's Anthropic organization. He has a terminal open and an API key in an environment variable, and he would rather not write a program for a one-off check.

One curl command to the Claude API's beta List Users endpoint does it:

```bash
curl https://api.anthropic.com/v1/organizations/users \
    -H 'anthropic-version: 2026-10-21' \
    -H "Authorization: Bearer $ANTHROPIC_API_KEY"
```

The command sends a `GET` request to `/v1/organizations/users`. The key from `$ANTHROPIC_API_KEY` goes in the `Authorization` header as a Bearer token. The `anthropic-version` header, set here to `2026-10-21`, is optional for this endpoint. The JSON reply lists members in `data`, 20 per page by default, and `has_more` tells him whether there are further members to fetch.